After a desktop update, staff at a retail chain report that turns in the Claude tab sometimes fail. The network engineer, Omar, remembers that all Claude traffic passes through the company's own proxy, which rejects requests with content it doesn't recognize. That proxy is worth checking. In Claude Desktop on 3P with Google Cloud's Agent Platform, version 19.39161.1 or later, a session in the Claude tab in **Manual** mode asks the inference provider to review Claude's shell commands and the sub-agents that Claude starts. If a proxy refuses requests that ask for the review, turns in the Claude tab can fail.

The fix belongs in the proxy: Omar has it pass each request through unchanged. Setting `autoModeEnabled` to `false` doesn't stop these requests, and no Claude Desktop setting turns the review off.